**Retention period for Claude Tag sessions**, the Enterprise plan setting that deletes inactive Claude Tag sessions, can end background activity along with a session. If the deleted session was still following another Slack channel, subscribed to a pull request, or watching a published page, that activity can stop, and no notice is given when it does.